**Q: How often is Launch Radar supposed to run? I figured there'd be a schedule setting inside the agent itself.**

There isn't one inside the agent. For Launch Radar, the legal triage template in anthropics/claude-for-legal, the cadence is configured in your own scheduler, such as cron, Temporal, Airflow or EventBridge. The horizon, meaning how far ahead the scan looks, is passed in the steering event sent to the agent. A typical setup is a weekly scan with a 4–6 week horizon, and the default is weekly / 6 weeks. Alongside the scheduled scan, the template typically handles on-demand triage of a single ticket, for the moment when a product manager asks the product counsel "is this a problem?"